**Q: I'm prototyping with the Claude Agent SDK, and approving every file change is slowing me down. Is there a setting that lets Claude just edit code?**

Use the `acceptEdits` permission mode. It auto-approves file operations, so Claude can edit code without an approval prompt. It isn't a blanket approval: other tools, such as Bash commands that aren't filesystem operations, still need normal permissions. The mode suits cases where you trust Claude's edits and want faster iteration, such as prototyping or working in an isolated directory. In Python, set it when you create the query:

```python
options=ClaudeAgentOptions(
    permission_mode="acceptEdits",
)
```

The TypeScript option is `permissionMode: "acceptEdits"`.